Writing a model name as a bare string is not how fallback models are chosen on the Claude API. Such a value is rejected with the 400 error `fallbacks: Input should be a valid array`, since `"default"` is the lone string allowed. Named models go in a list of entries, capped at three; going over the cap gives `fallbacks: List should have at most 3 items after validation, not {count}`. These rules govern the `fallbacks` field of server-side fallback, a beta enabled with `server-side-fallback-2026-07-01`.